**Telling Claude the purpose of a connected AWS role**

Connecting an IAM role in Claude Tag gives Claude the ability to sign in to AWS, but Claude also needs to know what the role is meant for. A short statement covers it, for example "Use the AWS CLI to read the S3 bucket example-reports in us-west-2. AWS access is already set up." The place for that statement is the custom instructions of the scope where the connection applies, and you add it once the role is connected.